Keoni helps with IT at a small nonprofit. He has heard that both his personal Claude subscription and the organization's shared one come with a monthly balance for running custom apps, and he wants to know where to turn each one on.

The balance is the monthly API credit for the Claude Platform that comes with Claude's Max, Ultra, and Team plans, announced by Anthropic on October 7, 2026. It has to be claimed, and claiming it means linking a Claude Console organization. The place to do so depends on the plan:

- On Max or Ultra, go to Settings > Billing.
- On Team, go to Organization settings > Billing.

So if Keoni's own plan is Max or Ultra, he links from Settings > Billing, and if the nonprofit is on Team, the link is made in Organization settings > Billing.